**How the fraud-detection skill divides work between code and model**

The fraud-detection skill in Anthropic's GitHub repository anthropics/healthcare (`plugins/healthcare/skills/fraud-detection/SKILL.md`) screens a Medicare or Medicaid claims corpus for fraud, waste and abuse (FWA). Its product is a ranked list of fully-cited investigation referrals for an SIU (special investigations unit) or program-integrity team. The skill is meant for requests to run a fraud sweep, screen claims for FWA, find billing anomalies or generate investigation referrals over a claims dataset.

Claims are checked against what the skill calls the public rulebook: NCCI MUE, OIG LEIE, CMS enrollment and PFS. The investigation has three tiers. A deterministic floor performs the detection, the model judges and narrates on top of it, and every dollar or rule allegation traces back to that floor.

The limit on the model's role is clearest in the Adjudicate stage of the skill's workflow. Detectors D2, D4, D7 and D13 produce findings that require judgment, and each such finding gets its own agent, which sets the finding's `status` and `adjudication.reason`. Findings from mechanical detectors are confirmed automatically. An adjudicating agent may dismiss a finding or downgrade it, but it may never add one.

The wording of the output is also constrained. Results are described as "indicators consistent with [scheme]" rather than as "fraud". The skill gives the reason that a pattern match doesn't establish intent, which is a downstream investigative or legal determination. It calls this phrasing standard SIU language, and its renderers use the same framing.